**Q: I just registered our collector with the Claude API and would like to know that it's reachable before I count on it. Can I trigger some kind of ping?**

The beta Telemetry Destinations endpoints of the Claude API have a test call for a registered OpenTelemetry destination:

```
POST /v1/organizations/telemetry_destinations/{destination_id}/test
```

It sends a single test span named `anthropic.test` to the destination, using the headers registered for that destination, and then reports how the destination answered. The span goes out once, without retries, so the reported answer reflects that one attempt. On the receiving side, `anthropic.test` is the span name to look for.